**Which models an unpinned Claude Code setup uses on Google Cloud**

Seeing `claude-opus-5-6` and `claude-sonnet-5-6` in use on Google Cloud's Agent Platform (previously Vertex AI) is expected when nobody has set a model pinning variable for Claude Code. The Opus ID fills the role of primary model, and the Sonnet ID fills the role of small/fast model. Sonnet 4.5 showing up for the small/fast role or for the `sonnet` alias matches how Claude Code behaved on Agent Platform before v2.1.332. These values are Claude Code's built-in default models.